**Can I delete my refusal branch after adding `fallbacks`?**

*Cleaning up code. Claude Fable 5.2 now has a server-side fallback configured, so refusal handling is dead code, right?*

Keep it. The beta `fallbacks` parameter on the Claude API re-runs a request that `claude-fable-5-2` declined on another model, but that model may decline as well. When a request uses `fallbacks` and the final response still has `stop_reason: "refusal"`, the whole chain refused: every model in it said no. Your TypeScript code still needs a path for that outcome, and `stop_details` supplies the structured information:

```typescript
if (response.stop_reason === "refusal" && response.stop_details) {
  console.log("Every model in the chain refused");
  console.log(response.stop_details.category, response.stop_details.explanation);
}
```

`category` may be null.